Tom's Claude Code mod registers a slash command at startup and then sets a counter. His automated test fires the startup event and sees no error, yet the counter is never set.

The cause is a missing stub, a function registered with `on` that answers in Claude Code's place during `claude plugin test`. When a `session.start` hook calls `$.command.register` and no stub answers, the call rejects with `no implementation for command.register`. The test kit skips the hook, so nothing after that call in the hook runs. The test doesn't fail at that point, which is why Tom saw no error. The skipped hook is listed under `the engine reported:` only if a later check fails. He adds the stub before firing the event:

```typescript
on('session.start', () => ({ cwd: '/work' }))
on('command.register', () => ({ value: undefined }))
await $.session.start({ surface: 'terminal', isInteractive: true, cwd: '/work' })
```